The `comments` skill of the regulatory-legal plugin, in Anthropic's claude-for-legal repository, offers a brief when a non-lawyer says that no attorney has reviewed a planned regulatory comment or response. The brief is meant to be brought to an attorney and has five parts: the rulemaking or inquiry (regulator, docket, deadline); what the proposed comment or response says and on what sections; open questions and what is unresolved; what could go wrong; and what to ask the attorney.